**Which iOS and macOS apps could reach Claude Fable models**

Calls to Claude Fable models and to Claude Opus 5.6 opened up for a specific group of apps on January 5, 2027. The group was defined by two conditions: the app runs on iOS or macOS, and it uses App Attest. A Mac app meeting both conditions, for example, became able to call Claude Opus 5.6 through that Claude Platform update for App Attest.